**Passing paths to a Claude Code hook without quoting**

A Claude Code command hook that references a path placeholder such as `${CLAUDE_PLUGIN_ROOT}` can avoid quoting altogether. Put the executable in `command`, which every command hook needs, and list the arguments in `args`. The executable is looked up on `PATH` and started with no shell, placeholders are filled in as plain strings, and every list element arrives as a single argument. This mode, triggered by the presence of `args`, is called exec form.

```json
{
  "type": "command",
  "command": "node",
  "args": ["${CLAUDE_PLUGIN_ROOT}/scripts/format.js", "--fix"]
}
```